**Reference: file formats that Claude's Microsoft 365 connector can read**

Finding a file and reading it are separate steps for Claude's Microsoft 365 connector. Search can return any ordinary file in your libraries, while reading works only for a fixed set of formats. The list applies to files in OneDrive and in SharePoint (SharePoint requires a work or school account).

| Category | Formats Claude can open |
|---|---|
| Office files | Word, Excel, and PowerPoint, including older .doc, .xls, and .ppt files |
| PDF | PDF files |
| Plain text | .txt, .md, .csv, .tsv, .json, .xml, .html, .htm, .log |

**Everything else.** A file in any other format can't be read. It still shows up among the search results, and when Claude tries to open it you see a "mime type '...' is not allowed" error.

**OneNote.** OneNote is not supported. With a work or school account, notebooks appear in SharePoint search results like other files, but a read attempt returns:

```
mime type 'application/msonenote' is not allowed
```

The way around this is to export the pages or sections you need to Word or PDF in the same library. Both formats are on the supported list, so Claude can open the exported copy.

**Applying the list.** Suppose a project library holds an old .xls budget, a .log file, a PDF contract, and a OneNote notebook of meeting notes. All four can turn up when Claude searches. Claude can open the first three as they are, and the notebook's content becomes readable once the relevant section has been exported.